**`AuthenticationError`: one status, four names**

`AuthenticationError` is how the Anthropic Python, TypeScript and Ruby SDKs report an HTTP 401 from the Claude API, the status for an invalid or missing API key. The name does not carry over unchanged to the other SDKs. PHP keeps the first word and raises `AuthenticationException`. Java switches vocabulary to `UnauthorizedException`, and C# follows Java's word with a prefix: `AnthropicUnauthorizedException`.